# Positioning One Claude Model Between Cost and Intelligence

Picture a frontier on which extra intelligence is paid for with extra cost. On Claude Platform, a workload that runs on a single model is placed along that frontier by five levers:

1. model choice
2. effort, the level you select for a request
3. re-running failures at a higher setting
4. budgets and caps
5. an elapsed-time clock

Each of these is a tradeoff, exchanging cost for intelligence. The order in which to try them depends on one question: does the model you use have a newer version? If it does, test that upgrade first. If it does not, open with an effort sweep, in which you measure your current model at several effort levels.

These levers differ in kind from free wins, which bring a workload closer to the frontier by removing spend while quality holds. The Batch API is one example. It halves the price of every token in a request, cached tokens included, provided you can accept results at any time within a 24-hour window. For unattended agent work such as backfills, evaluation runs and scheduled jobs, only prompt caching is a larger free lever. Batching does not combine with fast mode, message threads or Claude Managed Agents sessions.

A prompt audit is another free win, and it connects directly to model choice. Because each generation of Claude responds to prompts in its own way, text written for a retired model piles up over time. Audit against the model now in use, and repeat the audit whenever the model-choice lever moves.